Accepting the beta Enterprise Frontier Safeguards terms on Claude Models on Google Cloud (Anthropic managed) reaches beyond the workspaces you plan to use. Activity recording starts in the accepting organization and in other eligible ones tied to the same Verification Portal profile, through the Compliance API. Organizations added to that profile later can receive the Compliance API as well. From acceptance on, switching off Anthropic Human Review is also an option for an Organization Admin.